**How to clear a batch of fixes with Claude Code on the web**

Claude Code on the web, since renamed cloud sessions, lets a developer delegate coding work to Claude from a browser. These steps follow the workflow Anthropic described when it announced the feature on October 20, 2025.

1. **Connect repositories.** The announcement sent users to claude.com/code to connect a first GitHub repository. There is no need to open a terminal.

2. **Describe each task.** Write out what you need, and Claude handles the implementation.

3. **Start several tasks together.** Multiple tasks can run in parallel, across different repositories, all from a single interface. A bugfix in one repository does not have to wait for a routine change in another.

4. **Allow the network access the task needs.** Claude Code works inside a sandbox, an isolated environment with restrictions on what it can reach. Custom network configuration lets you choose the domains it can connect to from there. Anthropic's example is permitting Claude to download npm packages over the internet, which lets it run tests and validate its changes.

5. **Watch and steer.** Each session has an isolated environment of its own and shows progress in real time. If the work needs a different direction, you can steer Claude while it is still going through its tasks.

6. **Review the result.** Claude Code on the web creates pull requests (PRs, proposed changes to a repository) automatically and supplies clear summaries of what changed, which gives you a starting point for review.